**Responding to the `CLAUDE_CODE_ENABLE_CFC` warning**

The `CLAUDE_CODE_ENABLE_CFC` warning tells you that Claude Code ignored a project's attempt to turn on Claude in Chrome, its browser integration. No action is required, and you can carry on working. If you want a change, pick one:

- **Browser tools now**: exit, then start again from your shell with `claude --chrome`.
- **Browser tools in later sessions**: run `/chrome` at the Claude Code prompt and turn Chrome on by default.
- **No warning and no browser tools**: delete the `CLAUDE_CODE_ENABLE_CFC` line from the project's settings file.